**We wrote company-wide custom instructions for Claude Tag. If one team adds instructions for their Slack channel, do those overwrite ours?**

They don't replace yours; they are added on. Claude Tag concatenates custom instructions from the top down across its three scopes. First come the instructions on the Slack page, the organization-wide root that every channel gets. Next come those of the paired workspace, and last those of the individual channel. In that team's channel, Claude Tag works with your company-wide text, any workspace text, and then the channel's own additions. A thread already running keeps the custom instructions it began with, so check the result from a new top-level thread.